**House rules for any code that calls Claude on behalf of a customer**

These rules cover the user profile ID, the `uprof_` value that identifies one end customer to Anthropic.

**Rule 1: Every customer request carries the ID.** It travels in the `anthropic-user-profile-id` header. Token counting, Message Batches and OpenAI SDK compatibility calls count as requests too. Our internal customer number is never the header value.

**Rule 2: The server picks the ID.** Look it up in our record of the signed-in customer. A value supplied by the customer's client is off limits, because it would let one customer send traffic under another's profile.

**Rule 3: Set it once.** The shared API client wrapper or the gateway sets the ID, and feature code doesn't. In the Anthropic Python SDK, passing `user_profile_id` adds the header:

```python
message = client.messages.create(
    model="claude-opus-5-6",
    max_tokens=1024,
    messages=[{"role": "user", "content": "Hello, Claude"}],
    user_profile_id=profile_id,
)
```

**Rule 4: One customer per batch.** A Message Batch has a single header, and it covers all the requests inside. Group work by customer before submitting.

**Rule 5: Know the exceptions.** `/v1/chat/completions` disregards a `user_profile_id` placed in the body, so send the header. Amazon Bedrock is the reverse case and expects the ID in the request body. Claude Managed Agents sessions ignore user profile IDs altogether.

**Rule 6: People go in `metadata.user_id`.** A company has one profile, and that profile stands for the company. When a Messages request comes from one identifiable person, you may add an identifier for them in `metadata.user_id`. This is optional, and it belongs in the request's `metadata` object. The `metadata` field on the user profile is a different thing.